Some nightly jobs at a recipe-indexing site fail, yet the log line meant to explain the failure is always blank. The developer reads a field called `error` at the top of the event that closes each job.

The jobs are workflow runs, the units of many-piece work in Claude Managed Agents dynamic workflows (beta, header `managed-agents-2026-04-01`). The closing event, `workflow_run.status_ended`, has no top-level `error` field. The details sit inside `result`, and only when `result.type` is `"error"`:

```json
{"type": "error", "error": {"type": ..., "message": ...}}
```

The logger should check `result.type` and then read `result.error.type` and `result.error.message`. A `completed` or `stopped` result has no `result.error` at all. The `message` is a short sentence written by the server and contains nothing from the run, so the developer can safely write it to the log.